A control, in the Security posture feature of claude.ai Organization settings, is one recommended setting or practice. Single sign-on is an example. Security posture works through a list of these controls and assigns a result to each. Every control has a display name and an identifier, and the identifier does not vary between organizations: a given control carries the same identifier for all of them.